Users waiting on a chat reply notice delay, so the token-spending level matters for that kind of product. With Claude Sonnet 5.5, begin at either `medium` or `low`. With Claude Sonnet 5 or Claude Sonnet 4.6, the fit for busy or time-sensitive chat and non-coding requests is `low`. The setting is the effort parameter, shown here in a Python Messages API call:

```python
client = anthropic.Anthropic()

response = client.messages.create(
    model="claude-sonnet-5",
    max_tokens=4096,
    messages=[{"role": "user", "content": "Suggest a name for a book club."}],
    output_config={"effort": "low"},
)
```